# How to retrieve a user profile's Google-managed data controls with curl

Every user profile in the Claude API has one Google-managed data controls object. It records the encryption keys and storage buckets that are set per region for Claude on Google Cloud's Agent Platform.

**1. Send the request.** Put the profile's ID (`uprof_...`) in `USER_PROFILE_ID`. The endpoint is in beta, so the `anthropic-beta` header must contain `google-managed-data-controls-2026-09-01`.

```bash
curl https://api.anthropic.com/v1/user_profiles/$USER_PROFILE_ID/providers/google/data_controls \
    -H 'anthropic-version: 2026-10-21' \
    -H 'anthropic-beta: user-profiles-2026-09-04,google-managed-data-controls-2026-09-01' \
    -H "Authorization: Bearer $ANTHROPIC_API_KEY"
```

**2. Read the response.** An example 200 response looks like this:

```json
{
  "bucket_label_value": "2f6d8c3a-91b4-4e57-8a0c-d5e1f7b3a924",
  "cmek": {
    "retired_keys": [
      {
        "expires_at": "2026-09-29T09:14:03Z",
        "external_key_id": "ekey_01SDCCSbTxrXDpWc1phhtcfK",
        "region": "us"
      }
    ],
    "type": "disabled"
  },
  "storage": {
    "retired_buckets": [],
    "type": "disabled"
  },
  "type": "google_managed_data_controls",
  "updated_at": "2026-08-30T09:14:03Z",
  "user_profile_id": "uprof_011CZkZCu8hGbp5mYRQgUmz9"
}
```

**3. Identify the top-level fields.** There are six: `type`, `bucket_label_value`, `cmek`, `storage`, `updated_at` and `user_profile_id`. The value of `type` is always `google_managed_data_controls`, and `user_profile_id` tells you which profile the controls belong to.

**4. Look inside each control.** Both controls are off in this example, yet neither object is bare. The `cmek` control (customer-managed encryption key) is `disabled` and still lists one retired key for the `us` region, described by `expires_at`, `external_key_id` and `region`. The `storage` control (customer-owned storage) is `disabled` as well and returns `retired_buckets`, which is an empty array here.